Only one conversation in fifty needs the web in a moving-company quote assistant, so its developer wants the browsing definitions loaded on demand. She adds `defer_loading: true` at the top level of the `browser_toolset_20260801` entry and receives an `invalid_request_error`.

`defer_loading` keeps a tool out of the initial system prompt until the tool search tool surfaces it. On a client toolset (the browser use tool or `computer_toolset_20260801`), it is set per member inside `configs`, never on the entry. Tool search loads and expands the toolset as one definition, so every enabled member needs the same value. Mixed values cause the same error.

In Python, with `enabled_members` holding the names of all enabled members:

```python
browser = {
    "type": "browser_toolset_20260801",
    "configs": {m: {"defer_loading": True} for m in enabled_members},
}
```

The request must also declare a tool search tool that isn't itself deferred.